The approval prompt is the closing part of the email digest produced by the inbox-manager skill in Anthropic's Small Business plugin. It is one question with two ways to answer, and the skill rules out a third. The owner can either send all the drafted replies or review them one at a time. In the skill's made-up worked example, which has 11 drafts, the prompt reads:

```
Send all 11 drafts, or review them one at a time?
```